Deepgram's saved JSON response holds much more than the spoken words, so the Claude Cookbook's April 10, 2024 Python notebook pulls out just the transcript string, both for printing and for sending to Claude. It parses the file using `json.load` and then descends through nested keys and the first item of two lists.

```python
import json

def get_transcript(transcription_file):
    with open(transcription_file) as file:
        data = json.load(file)
        result = data["results"]["channels"][0]["alternatives"][0]["transcript"]
        return result
```

The text sits at `results`, then `channels[0]`, then `alternatives[0]`, under the key `transcript`.